**mypy flags `from anthropic.types.beta import BetaBase64PDFBlockParam` since we installed `anthropic` 1.x. Is updating the import line enough?**

The import is the first edit, and every other reference to the name needs the same change. `BetaBase64PDFBlockParam` was removed in version 1.x of the Python SDK. Its replacement is `BetaRequestDocumentBlockParam`, which lives in the same `anthropic.types.beta` module.

```python
# 0.x
from anthropic.types.beta import BetaBase64PDFBlockParam

# 1.x
from anthropic.types.beta import BetaRequestDocumentBlockParam
```

Search for the old name in annotations and anywhere else it appears, and swap it there as well. This is a pure rename and the type is identical, so the values you build with it stay exactly as they were.